Claude Haiku 5.5 has its thinking listed as "Adaptive", without the words "always on". Adaptive thinking lets a model decide how much to think, steered by effort. Claude Fable 5.2, Claude Opus 5.6, Claude Opus 5.5 and Claude Sonnet 5.6 are each listed as "Adaptive (always on)". On knowledge cutoff, Claude Haiku 5.5 matches Claude Fable 5.2 at June 2026, while Claude Sonnet 5.6 extends to October 2026.